An agent that thinks after tool results through the `interleaved-thinking-2025-05-14` beta still has a cap on its extended thinking budget: the context window of the Claude model it calls. A `budget_tokens` value above that size has to come down to the window size or less. Until it does, the Claude API refuses the request with status 400, error type `invalid_request_error`, and the text "`thinking.budget_tokens` should not exceed maximum possible tokens in the context window." Extended thinking is a deprecated setting for earlier Claude models, and only certain of those models honor the beta.